Choosing a model for an agent that must remember things between Claude Managed Agents sessions means picking from twenty IDs. The Haiku options are `claude-haiku-4-5-20251001` and `claude-haiku-5-5`. Sonnet offers `claude-sonnet-4-6`, `claude-sonnet-5`, `claude-sonnet-5-5` and `claude-sonnet-5-6`. For Opus, there are `claude-opus-4-5-20251101`, `claude-opus-4-6`, `claude-opus-4-7`, `claude-opus-4-8`, `claude-opus-5`, `claude-opus-5-5` and `claude-opus-5-6`. Mythos contributes `claude-mythos-preview`, `claude-mythos-5`, `claude-mythos-5-1` and `claude-mythos-5-2`, while Fable adds `claude-fable-5`, `claude-fable-5-1` and `claude-fable-5-2`. These are the models that memory stores, a beta feature, support.